From one day to five years, the lifetimes in a Claude Enterprise MCP tunnel cover a wide span. At the short end, 1 or 7 days belongs to the setup token. A fixed 90 days is the server certificate's term, while a choice among 90, 180, and 365 days applies to the connect token. The 5-year term is that of the certificate authority (CA). These four credentials and figures describe a tunnel whose certificates were created by the tunnel stack's setup component.